**Q: Our Primary Owner activated HIPAA compliance in Claude Enterprise and accepted the BAA. Does that extend to Claude Code on our developers' laptops?**

Those two steps aren't enough. For Claude Code (local mode) and Claude Cowork (local mode) to fall under Anthropic's Business Associate Agreement (BAA), the Primary Owner of your HIPAA-ready Claude Enterprise organization must also apply the HIPAA configuration to both products. That configuration is an organization setting, added on top of activating HIPAA compliance under "Data and privacy" and accepting the BAA. "Local mode" means a session running on a member's own computer: Claude Code in the terminal, Claude Code in the Code tab of Claude Desktop, or Cowork in Claude Desktop.